After a developer's home-made hook slowed every Claude Code session in a shared repository, Hana, the team's administrator, decided to stop personal and project hooks without losing the company's own.

She deploys the `"hooks"` lock of `strictPluginOnlyCustomization` in `managed-settings.json`, since the key is managed-only:

```json
{
  "strictPluginOnlyCustomization": ["hooks"]
}
```

Hooks defined in user, project, and local `settings.json` stop running. So do hooks declared in the frontmatter of personal and project skills, custom commands, and agents, including those under `--add-dir` directories.

Two kinds keep running. Hooks in managed settings are untouched, which is where Hana keeps the company's. Hooks from plugins also run, apart from skills-directory plugins, the plugin folders that users keep under `~/.claude/skills/` or `.claude/skills/`.